**I assumed the remote Microsoft 365 connector for Claude Desktop on 3P is read-only after I give admin consent. Is it?**

It is not. Alongside the read permissions, the admin consent screen for Anthropic's connector app lists write permissions such as `Mail.Send` and `Files.ReadWrite.All`. Selecting **Accept** approves the entire list for every user in your Entra tenant, so write actions become available to everyone who uses the remote connector.

To keep the connector read-only, or to restrict write actions to particular users, accept the consent first and then revoke the write scopes. Do this before you deploy the Claude Desktop configuration. In the Entra admin center, the app appears under **Enterprise applications** as **M365 MCP Server for Claude**.